**A marketplace entry as the plugin manifest**

A marketplace entry acts as the manifest for a Claude Code plugin that has no `plugin.json`, and the entry's `strict` field makes no difference in this case. The `hooks` field of such an entry should be an inline object. Writing a file path or an array there instead causes an error such as `not yet supported in a marketplace entry` to appear in the **Errors** tab of `/plugin`.